**Keeping sessions away from proxy, runner and orchestrator infrastructure**

A Claude Code session on a self-hosted runner should have no path to the secrets, VM images, snapshots, disks, or machines of the proxy, the orchestrator, or any other runner. Closing that path means restricting every identity the session can act with. With the self-hosted Agent Proxy, now in public beta, those include credentials stored in the secrets file or in Claude Tag bundles (which allow hosts and supply sign-ins), the cloud identity of the proxy, and the identity the runners hold.